**Are there naming rules for agents on a Claude Managed Agents roster? I have two called "Reviewer", and I thought of naming my coordinator "self" so its copies are easy to spot.**

Both plans break a rule. The roster is the list of agents a coordinator can spawn in a multiagent session (beta), and names must be unique across it. Rename your pair to something like "Concurrency reviewer" and "Style reviewer", which also helps because the coordinator picks delegates by name and description.

Don't name any agent `self`. The roster entry `{"type": "self"}`, which lets the coordinator spawn copies of itself, is listed under the coordinator's own name. A coordinator named "Engineering lead" sees that entry as "Engineering lead", so keep that name off the other roster agents too.